Reusing one "missing means null" routine for all fields saved time for a developer of a construction bidding tool, until records of Anthropic's access without a profile ID stopped verifying under the newer format.

Optional fields follow a separate rule in the Access Transparency transparency log (beta, Compliance API), where each event is hashed as a leaf. Leaf version `0x02` includes `user_profile_id` only if the Activity Feed serves it as a string, and an empty string counts. An omitted or `null` value means the key is left out of the leaf entirely, so an optional field never appears as `null`. Any other JSON value, such as a number or an object, is grounds to reject the event. In Python:

```python
value = event.get("user_profile_id")
if isinstance(value, str):
    leaf["user_profile_id"] = value
elif value is not None:
    raise ValueError("reject event")
```